**Telling non-technical users what a helper agent is doing**

Hannah's market-research app shows analysts how long each helper agent has run and how many tools it has used. The analysts say the numbers mean little to them, and they want a sentence describing the work in progress. Hannah considered writing her own summarizer.

The Claude Agent SDK for TypeScript, which her app uses, offers this as an option. Version 0.2.72 added `agentProgressSummaries`, which enables periodic AI-generated progress summaries for running subagents (helper agents working on delegated tasks). It covers both foreground and background subagents.

The summaries arrive on `task_progress` events, in the `summary` field added in the same release. Hannah enables the option, reads `summary` from those events, and displays the text next to her existing counters. The summaries are periodic, so the text refreshes at intervals while a subagent runs.